**Q: Our build machines are often offline. How do I keep Claude Code's cached plugin marketplace around when the git update can't reach the network?**

Use the `CLAUDE_CODE_PLUGIN_KEEP_MARKETPLACE_ON_FAILURE` environment variable. Claude Code 2.1.90 (April 1, 2026) added it to keep the existing plugin marketplace cache when `git pull` fails, and it was described as useful in offline environments such as yours.

The variable concerns the copy of the marketplace that is already cached on the machine. When the pull fails, Claude Code holds on to that existing copy. Set it in the environment of the machines that run Claude Code, and confirm with `claude --version` that they are on 2.1.90 or later.